Gluing the access token onto the end of the server address was the first idea at a drone-mapping startup, whose Go service lets an agent read the team's GitHub code. Claude Managed Agents (under `client.Beta` in the Go SDK) keeps the secret out of the agent definition altogether. In `client.Beta.Agents.New`, an MCP server, meaning an external server that supplies tools, is declared with only a name and a URL:

```go
MCPServers: []anthropic.BetaManagedAgentsURLMCPServerParams{{
    Name: "github",
    URL:  "https://api.githubcopilot.com/mcp/",
}},
```

The credentials for that URL are stored in a vault, a container for credentials created with `client.Beta.Vaults.New`. The vault joins in when the session is created: `client.Beta.Sessions.New` takes `VaultIDs: []string{vault.ID}`. The startup therefore creates the agent once without any token, stores its ID, and supplies the vault at session creation.